Building a chart, a filter, or formatting in a spreadsheet is a task Claude can take on, and so is writing a formula, updating a cell, or adding a row, column, or tab. Looking up a value and producing a summary or analysis of the data belong to the same set of abilities. All of them come from the Google Sheets plugin in the Claude marketplace.